**Trimmed the prompt, want a quick number**

After cutting unused text from a prompt, a developer may want to know whether the Claude API call returns sooner without running every task in the project. Timing that one request shape is enough to see the effect, and the same holds for turning on prompt caching or adjusting a per-call setting. The tool for this is a timing probe. Seconds saved reveal nothing about whether answers held up, so the trimmed prompt goes through the project's quality eval before it counts as a win.